`/add-commerce-flow`, a command in the commerce-builder Claude Code plugin, begins by locating two things. The first is the reference repository, `anthropics/commerce-agents`, which may be the current repo, a local clone or a fresh clone. The second is the user's agent: its skills directory, its backend and its config, all three of which a project made by `/scaffold-commerce-agent` has. When no agent exists, the command tells Claude to stop and suggest `/scaffold-commerce-agent`.